**Showing a pull request's check results under the Claude Code prompt**

A line under the prompt that refreshes every minute with the state of a pull request's checks takes one hook in a mod. The session opens immediately, sixty seconds pass, and the first line appears with `⚠`, the mod's name, `checks:` and a summary produced by your own `summarize` function.

```javascript
on('session.start', async ($, e, next) => {
  $.clock.every(60_000, async () => {
    const status = await $.process.run(['gh', 'pr', 'checks', '--json', 'state'])
    $.ui.status('checks: ' + summarize(status.stdout))
  })
  // Not waiting for the timer
  return next(e)
})
```

The repetition comes from `$.clock.every`, and the display from `$.ui.status`.